**Need the log one-liners for a Claude Enterprise MCP tunnel test, Kubernetes and Compose both.**

Each one filters the `mcp-proxy` log for `request completed`, and you run it within 2 minutes of the test tool call, as both look back only that far.

Helm:

```bash
kubectl -n mcp-tunnel logs -l app.kubernetes.io/component=gateway \
  -c mcp-proxy --prefix --tail=-1 --since=2m | grep "request completed"
```

Docker Compose, from the install's deployment directory:

```bash
docker compose logs --since 2m mcp-proxy | grep "request completed"
```

An install with another install name takes that name in place of `mcp-tunnel`. When the tunnel runs on several clusters or hosts, read the log on each and repeat the call until each shows a new line, unless your procedure names a particular install to test.